**Zoom error code 200 with HTTP 401: invalid credentials**

Code `200` returned with HTTP 401 indicates a missing or invalid token in a Zoom REST API call:

```json
{
  "code": 200,
  "message": "Invalid credentials."
}
```

The common-errors reference in the partner-built Zoom plugin, part of Anthropic's knowledge-work-plugins repository, advises three checks. The header `Authorization: Bearer ACCESS_TOKEN` must be present, the token's format should be JWT, and the token must be for the correct account.